**Worked example: a first Java request to Claude Opus 4.6 on Amazon Bedrock**

This example asks Claude Opus 4.6 a question through Amazon Bedrock's `bedrock-runtime` endpoint, using the Anthropic Java SDK.

The build needs two artifacts, the core SDK and its Bedrock module, both on version 2.x. In Gradle:

```groovy
implementation("com.anthropic:anthropic-java:2.+")
implementation("com.anthropic:anthropic-java-bedrock:2.+")
```

A Maven build gives both dependencies the version range `[2.0.0,3.0.0)`. Staying on 2.x is deliberate. The latest Anthropic SDK defaults to API version `2026-10-21` even on Bedrock, and Claude models numbered 4.6 or lower, Opus 4.6 among them, don't support that version there and can answer with a 400 error.

```java
import com.anthropic.client.AnthropicClient;
import com.anthropic.client.okhttp.AnthropicOkHttpClient;
import com.anthropic.bedrock.backends.BedrockBackend;
import com.anthropic.models.messages.MessageCreateParams;
import com.anthropic.models.messages.Message;

void main() {
    AnthropicClient client = AnthropicOkHttpClient.builder()
        .backend(BedrockBackend.fromEnv())
        .build();

    MessageCreateParams params = MessageCreateParams.builder()
        .model("global.anthropic.claude-opus-4-6-v1")
        .maxTokens(1024L)
        .addUserMessage("Name the largest planet in the solar system.")
        .build();

    Message response = client.messages().create(params);
    response.content().stream()
        .flatMap(block -> block.text().stream())
        .forEach(textBlock -> IO.println(textBlock.text()));
}
```

Passing `BedrockBackend.fromEnv()` to `.backend(...)` is what makes this a Bedrock client, and the class comes from the package `com.anthropic.bedrock.backends`. The model is named by its Bedrock ID, `global.anthropic.claude-opus-4-6-v1`. The request goes out through `client.messages().create(params)`, and the final statement prints each text block of the response.

Listing the models available on Bedrock is a job for AWS's own Bedrock client, which is a separate dependency. A Java project gets it by adding `software.amazon.awssdk:bedrock` to the build.